The `agent` field of `POST /v1/sessions` accepts a plain ID string in Claude Managed Agents (beta, `anthropic-beta: managed-agents-2026-04-01`). For an MCP-enabled agent, the string names an agent that has already been created, since a session can't start before its agent exists. The rest of the body gives the environment, enables async tools and attaches the vault that holds the MCP server's credentials:

```json
{
  "agent": "agent_abc123",
  "environment_id": "env_abc123",
  "async_tools": { "type": "enabled" },
  "vault_ids": ["vlt_abc123"]
}
```

The object form, `{"type": "agent", "id": "agent_abc123", "version": 1}`, is also accepted.